Thinking blocks lead the `content` array of a Messages API response whenever Claude thinks, ahead of `text` and `tool_use` blocks. Their number varies: none, one, or several in a row. Each holds either reasoning or one progress update. Responses that involve server tools add a further position, since more thinking blocks can follow a tool result within the same response.